**`builtinToolPolicy`, `disabledBuiltinTools` and `toolSearchEnabled`**

These three managed-configuration keys concern tools in Claude Desktop on 3P, the third-party deployment of the desktop app. `builtinToolPolicy` appears in the app as "Built-in tool policy", `disabledBuiltinTools` as "Disabled built-in tools", and `toolSearchEnabled` as "Enable tool search". All three are filed under Capabilities. Each has the Admin Console badge, so it works with that deployment type in addition to an MDM profile, the local configuration file or a bootstrap server, which are the usual routes unless a key's label says otherwise.